A large table pasted into a Claude API prompt is billed as input even when only one computed answer is wanted from it. Mounting the file with the Files API and letting the model compute through code execution keeps everything except the answer out of the context. With nothing to extract or compute, though, the sandbox round-trip only adds tokens, so the technique is skipped. The general rule behind this example is to supply the essentials and let the model retrieve the remainder, checking each technique's skip conditions first. Its name is progressive disclosure.